"Select custom apps" is the temporary way to add Claude for Intune, the managed version of Claude for iOS on Enterprise plans, to a Microsoft Intune app-protection policy. It lets an admin type the bundle ID `com.anthropic.claudeforintune` by hand while the app is missing from Microsoft's protected apps list. Once Microsoft adds Claude for Intune to that list, admins will pick it from the list of public apps, and the custom-app entry will no longer be the method.